Suppose a request to Claude Haiku 5.5 combines tool use with structured outputs, and the developer adds or removes a tool while leaving the JSON schema alone. The compiled grammar that the Claude API cached for that request is no longer valid. A changed tool set is one trigger for grammar cache invalidation on all models numbered 5.5 or lower and on Claude Mythos Preview.